JPMorganChase checks every code change with thousands of automated tests and approval gates, according to Anthropic's November 9, 2026 article on Claude Code at the firm. An automated gate returns a hard pass or halt, and the pipeline enforces that result, so Claude cannot sign off on its own work. People at JPMorganChase stay accountable for every production change.